Six of the eight sections of an 8D corrective action report come back populated in a Claude for Manufacturing draft: D1 through D5, plus D7. The other two, D6 and D8, remain placeholders. Material meant for the customer does not go out until someone has approved its redactions, which are shown as a diff that can be reviewed. Both the drafting pattern and the approval step for the customer pack are set by the root-cause-capa skill.